A platform engineer is tidying her team's settings for Anthropic Sandbox Runtime (srt). She has learned that an entry can be written as an object so it names one exact path instead of a wildcard pattern. She wants to use that form everywhere and add a note field to each object.

The form is limited. The four filesystem lists `denyRead`, `allowRead`, `allowWrite` and `denyWrite` accept it, but `credentials.files` does not.

```json
{
  "filesystem": {
    "denyRead": [{ "path": "/work/*.env", "literal": true }]
  }
}
```

The object's shape is also strict. srt rejects an object that lacks `"literal": true`, and it rejects an object with any other key. Her note field would be refused, so each object holds only `path` and `literal`.